**Downloading a file with an `api-key` header**

One platform's file download request passes its key in an `api-key` header instead of an `Authorization: Bearer` header. Its host name begins with the resource and ends in `services.ai.azure.com`, and the path begins with `/anthropic`. The version header is set to `2026-10-21`.

```bash
curl https://$ANTHROPIC_FOUNDRY_RESOURCE.services.ai.azure.com/anthropic/v1/files/$FILE_ID/content \
    -H 'anthropic-version: 2026-10-21' \
    -H "api-key: $ANTHROPIC_FOUNDRY_API_KEY"
```

That platform is Microsoft Foundry, and the call is the Download File endpoint of Claude's beta Files API.